Was a dynamic workflow midway through its work when your backup of self-hosted Claude Managed Agents was made? If the backup comes from 0.20.0 or later, the server picks that run up again after a restore, so steps that already happened may be repeated. Decide which runs should stay stopped, and end them while all servers are still down. The tool for both listing and ending runs is `cma-server sched`, and the documentation shipped in the new release's archive explains how to use it.